Fatima is digitizing her grandmother's recipe cards and plans to save each reply from Claude straight into a file. She wants the files to hold the recipe alone, and she has begun sketching cleanup code to trim any introductory or closing remarks.

A sentence at the end of the prompt addresses this directly. Several transcription prompts in the Claude Cookbook, which uses the Anthropic Python SDK with `claude-opus-5-5`, finish with an output restriction:

- "Only output the code." for a Stack Overflow screenshot
- "Only output the text and nothing else." for handwritten notes
- "Only output the JSON and nothing else." for an org chart

In those three examples, Claude returned only the requested content with no commentary. For the recipe cards, Fatima puts the restriction in the text block that accompanies the image block in her user message:

```python
{"type": "text", "text": "Transcribe this text. Only output the text and nothing else."}
```